Priya runs support engineering at a logistics firm, and her team built an assistant that answers staff questions from internal manuals using Claude on Google Cloud's Vertex AI. Some replies are confidently wrong. She has rewritten the prompt three times with no improvement, and when she finally logs what gets sent, she finds unrelated passages pasted in as background.

Her assistant is a RAG (Retrieval Augmented Generation) pipeline: it retrieves pieces of documents and inserts them into the prompt. The step to examine is text chunking, meaning the way the manuals are broken into those pieces. Chunking is one of the most critical steps in building a RAG pipeline, and it directly affects the quality of the whole system. A poor strategy puts irrelevant context into prompts, which can cause completely wrong answers. Priya should look at how her documents are split, test with real manuals, and refine the method.